**Q: My resume loop on the Claude API has exited because no token came back. So the answer is finished and I can run whatever tool calls are in it, right?**

Not necessarily. With Resumable Messages (beta, header `resumption-2026-10-08`), which continue one assistant turn across requests, a missing resumption token only tells you to stop resuming. Your next step is reading `stop_reason` on that last response. Six values have their own handling under the Resumable Messages stop-reason rules: `tool_use`, `refusal`, `model_context_window_exceeded`, `max_tokens`, `server_timeout` and `pause_turn`. Follow the rule for whichever one you received. On tools specifically, a response that stopped with `refusal` must not have its tool calls executed. A value such as `end_turn` is what marks a turn that has ended.